Sagal Rojas coordinates volunteers for a food bank and keeps the shift roster on a monday.com board. She is tired of copying changes back by hand after planning them in a chat, and she asks a practical question: if Claude Cowork works out a new schedule, can it update the board itself, or can it only read what is there?

The monday.com plugin for Claude Cowork has full read and write access to monday.com. Its listing states this as "Full read and write access via OAuth" and describes the connection as secured with OAuth. For Sagal, write access means Claude Cowork can change the board as well as report on it. The listing's own examples include adding a task, assigning it and moving it to In Progress, which are the same kind of edits her roster needs.